The resize skill in the Canva plugin for Claude takes a Canva design and resizes it for Facebook, Instagram and LinkedIn in one step. According to the plugin's marketplace listing, the skill handles all major social platforms in parallel, with exact pixel specifications. The listing's example prompt for it identifies the design in the request: "Resize design DABcd1234ef for all social media platforms".